**I assumed the old MCP `enterprise` group was just `hosting` under another name. Wasn't it?**

Not in the end, although the confusion was real. SEP-1302, the Model Context Protocol (MCP) governance proposal created on 2025-08-05 to formalize Working Groups and Interest Groups, cited this very pair as its example of overlapping scope. The stated motivation for `enterprise` sometimes sounded as if it might be another flavor of `hosting`. The community eventually settled on a distinction which made clear that one was not a direct subset of the other. Cases like this led the SEP to put overlap questions into the group creation templates. The SEP is Final and stands as a historical record of the accepted design.